**We still have some managed laptops with the old Claude Science desktop app. Which registry policy or managed-preferences profile controls its settings?**

Neither one does. The Claude Science desktop app doesn't read a system-level managed-preferences file or registry policy keys, so no operating system has a native MDM (mobile device management) configuration channel for it. The supported way to set keys organization-wide is to push the per-member config.toml with your MDM or endpoint tool. That file goes in `~/.claude-science/config.toml` on macOS and Linux, or `%USERPROFILE%\.claude-science\config.toml` on Windows. Keep in mind that the standalone app has closed: access ended on December 16, 2026 (January 8, 2027 for Enterprise), and Claude Science is now in Claude.